**Q: Which platform moves does the AWS Transform plugin for Claude cover?**

There are four, according to the plugin's listing in the Claude marketplace:

- .NET Framework to .NET 8/10
- Mainframe COBOL to Java
- VMware virtual machines to EC2
- SQL Server to Aurora

Two of these modernize application code, one moves virtual machines to AWS, and one migrates a database. Each has a matching example prompt on the listing. For instance, "move VMware to EC2" migrates virtual machines to AWS, and "convert SQL Server to Aurora" plans and executes a database migration. Apart from these four platform migrations, AWS Transform also handles language and SDK version upgrades.